Claude Opus 5.5 supports computer use (desktop control) only through the computer toolset, `computer_toolset_20260801`, on the Claude API and on Google Cloud. Sending the earlier `computer_20251124` tool on those two platforms returns a 400. Amazon Bedrock differs: it still accepts `computer_20251124` for this model. For trying out the migration's request and agent-loop changes, use Claude Opus 5, which accepts both forms.